Three Opus models (`claude-opus-5`, `claude-opus-5-5`, `claude-opus-5-6`) and three Fable models (`claude-fable-5`, `claude-fable-5-1`, `claude-fable-5-2`) share a capability with two Sonnet models (`claude-sonnet-5-5`, `claude-sonnet-5-6`) and two Mythos models (`claude-mythos-5-1`, `claude-mythos-5-2`). All ten work with the Claude Platform feature that has the API retry a refusal on another model and return one response. That feature is server-side fallback, in beta under the header `server-side-fallback-2026-07-01`.